**We run most of our fleet through instance group managers and templates. My understanding is that the Google Compute Engine MCP server for Claude has tools for both of those. Is that correct?**

Yes. The Google Compute Engine MCP server on the Claude marketplace lists three tools for each.

Instance group manager tools:

```
get_instance_group_manager_basic_info
list_instance_group_managers
list_managed_instances
```

Instance template tools:

```
list_instance_templates
get_instance_template_basic_info
get_instance_template_properties
```

All six names begin with `get_` or `list_`. On the template side, basic info and properties are separate tools, `get_instance_template_basic_info` and `get_instance_template_properties`.